**An unreachable Claude Code background session with its conversation intact**

A background session in Claude Code can become impossible to reach even though its conversation is safely saved. Every background session has its terminal running in a host process managed under the background service, and if that process dies while the service is still holding the connection to it, the session can't be opened. Claude Code describes this failure with the words `terminal host process died`.